Sending `server-side-fallback-2026-07-01`, the beta header for the Claude API's server-side fallback (retrying refusals on another model), clears two 400 errors when the header is what caused them.

```text
fallbacks: Extra inputs are not permitted
```

This one appears when the request has no accepted `server-side-fallback` beta.

```text
fallbacks: Input should be a valid array
```

This one appears when `"default"` is paired with `server-side-fallback-2026-06-01`. A list in place of `"default"` also resolves it. Each message has a second possible cause unrelated to the header: a platform that doesn't take the field, or a string other than `"default"`.